Many customers' Claude requests can share one workspace that has Enterprise Frontier Safeguards (EFS) on, so Anthropic needs a way to tell whose traffic is whose. Companies offering EFS to customers (beta) meet this need by including an ID with every request. The ID points to an API record that separates a given customer's or application's requests from the company's own and from other customers', and that record is called a user profile.